`report_findings` and `bash_20250124` are two tools that accompany the Workflow tool in Anthropic's Python example of an orchestration mode, a Claude API session switch for fanning work out to parallel subagents. Subagents receive `report_findings` so that their results come back as structured JSON and not as prose. `bash_20250124` is the Anthropic-defined bash tool, and the example runs it locally.